**Q: Are clinicians really adopting Elation Health's AI tools, or is it shelfware? Any numbers?**

Anthropic's customer story gives several. Elation Health launched its clinical AI platform in August 2025, and since then overall adoption of AI tools across the platform had more than tripled among active clinicians. Within that portfolio, Clinical Insights, the chart summary feature powered by Claude Haiku 4.5, emerged as the fastest-adopted AI feature. Its usage doubled after the migration to Claude, and weekly prescriber usage was steadily trending upwards. The tripling covers all of Elation's AI tools, while the doubling applies to Clinical Insights alone.